# How to Submit a Connector to Claude for Legal

Anthropic's Claude for Legal plugins, published in the GitHub repository anthropics/claude-for-legal, accept MCP (Model Context Protocol) connectors from outside providers. A connector is a server that gives Claude tools for working with the provider's system.

**Check that the invitation covers you.** CONNECTORS.md addresses builders and operators of legal data sources, research tools, CLM (contract lifecycle management) and DMS (document management) systems, eDiscovery platforms and practice management systems. The maintainers want these connectors because the plugins work best with authoritative sources behind them.

**Check the shape of your server.** It should be remote and served over HTTPS. Authentication can be OAuth or an API key, and the transport can be streamable HTTP or SSE.

Then follow the four submission steps.

1. Publish the MCP server, and document its tools, its auth flow and its data coverage.
2. Open a pull request that adds the server to the relevant plugin's `.mcp.json` file. The addition needs the URL, the auth method and a one-line description of what the server gives Claude.
3. Add a note saying which practice areas or plugins the connector is most useful for.
4. Wait for testing. The maintainers test the connector against the plugin workflows and merge.

**Know the two outcomes.** A connector that passes the retrieval-quality and injection-resistance checks goes in the default `.mcp.json`. Other connectors are documented in the plugin README, and users add them on their own.

Questions go in an issue on the repository. For partnership or integration questions, the contact is on each plugin's README.